A holding company on Claude Enterprise has a parent organization with several linked subsidiaries. Its central administrator wants to read a subsidiary's add-on audience rules without requesting a separate key from that subsidiary.

List Plugin Installation Settings (`GET /v1/organizations/plugins/{plugin_id}/installation_settings`) supports this through the `organization_id` query parameter. It requires a `read:org_audit` or `read:compliance_org_data` key that was created for all of the parent's linked organizations; the second scope works only while the Compliance API is enabled. She sets `organization_id` to the child organization's UUID or its `org_`-prefixed ID, and the Plugins API reads that child in place of the organization where the key was created.

Two errors are worth handling. A value that is neither a UUID nor an `org_` ID returns 400. A 404 comes back when the organization is not a child of the key's parent, or when the Plugins API is unavailable there.